`BetaManagedAgentsMemory` is the object that the Claude API's beta Retrieve a Memory endpoint returns. It represents a memory, which is a text document located at a path inside a memory store. A successful call to `GET /v1/memory_stores/{memory_store_id}/memories/{memory_id}` produces one such object, with fields that include `id`, `path`, `memory_store_id`, and `content`.